Admin API support on Claude Platform on AWS is limited to these route groups:

- Workspaces, under `/v1/organizations/workspaces`
- External keys, under `/v1/organizations/external_keys`
- Telemetry destinations, under `/v1/organizations/telemetry_destinations`
- The Usage and Cost Analytics API, at `/v1/organizations/analytics/usage` and `/v1/organizations/analytics/cost`

No other Admin API route is available on this platform. As with any public route that is not mapped to an `aws-external-anthropic` IAM action, the gateway denies the rest.